A professor asks for a trial forecast out of curiosity and says nothing about who will read it or what choice it should inform. Anthropic's Clinical Trial Forecast skill has defaults for this. Under the forecast_scope.md prompt, Claude fills the `report` field of project.json with `goal`, `decision`, `audience`, `scope_note`, `flip_criteria` and `sections`.

The `decision` is the person's own if stated. Since the professor gave none, it becomes what an investor or sponsor would decide on the forecast. The audience also has a fallback when the request names no other:

```json
"audience": "drug-development decision makers and clinical-development specialists"
```

`goal` says in a sentence what the forecast is for, and `scope_note` says in a line what the report covers and leaves out. `flip_criteria` names the evidence that would change the forecast materially. To get a different audience, he names one in his request.